While writing a post-incident review, an operations lead needs to explain why the status bot stayed silent at certain hours and why it softened its rating at others. The fictional `weather-week.md` example in Anthropic's anthropics/oncall-kit repository shows a routine that leaves this trail. Its weather routine, which rates a made-up web shop's checkout health as a mood, makes six posts in a week with a live incident, and every skip is logged with its reason.

Each judgment also leaves a flag in the stored report. The three judgments are the hold on an improving mood until a confirming cycle, the data-gap floor that keeps the mood steady when a metrics fetch fails, and the backlog discount for numbers still elevated by an earlier spike. The flags can drive behavior as well: the Wednesday 09:40 post fires off the flip of `backlog_discount_applied=true`.